Building evals from real traffic requires a record of what that traffic did. Picture a product that sends plain Messages API requests for one feature and runs Managed Agents sessions for another, with both going to the Claude API. Each kind of traffic can be traced, whichever Claude model serves it, and the traces appear in the team's existing observability platform. The feature is OpenTelemetry tracing, which the Claude API supports for the Messages API and Managed Agents on all models.